# Worked Example: A Zoom Host Types the Captions

A host running a C++ app built on the Zoom Meeting SDK for Windows wants to type closed captions personally. The calls below come from the captions example in the Zoom plugin, kept at `partner-built/zoom-plugin` in anthropics/knowledge-work-plugins.

**Getting the controller.** Caption calls go through an `IClosedCaptionController*`, which the meeting service supplies. The example stores it in a global variable and abandons initialization with an error if the pointer comes back null.

```cpp
IClosedCaptionController* g_captionController = nullptr;

void initializeCaptions(IMeetingService* meetingService) {
    g_captionController = meetingService->GetMeetingClosedCaptionController();
    if (!g_captionController) {
        std::cerr << "Failed to get caption controller" << std::endl;
        return;
    }
    // listener setup follows
}
```

**Switching on manual mode.** According to the example, only the host sets up manual captions. The general captions feature is enabled first and manual caption mode second.

```cpp
err = g_captionController->EnableCaptions(true);
if (err != SDKERR_SUCCESS) {
    std::cerr << "Failed to enable captions: " << err << std::endl;
}

err = g_captionController->EnableMeetingManualCaption(true);
if (err != SDKERR_SUCCESS) {
    std::cerr << "Failed to enable manual captions: " << err << std::endl;
}
```

**Choosing the typist.** The CC privilege is the right to type manual captions, and the host controls it with `AssignCCPrivilege`. Its first argument is a user ID and its second is a boolean.

```cpp
SDKError err = g_captionController->AssignCCPrivilege(userId, assign);
```

Because user ID 0 means the current user, this host passes 0 and true to take the privilege. Passing another participant's ID with true grants it to that person, and passing false removes it from the user named.